A warehouse coordinator asks Claude to create a purchase order through the company's internal ordering service. Claude reports that the request failed, and her first impulse is to type "try again".

The service sits behind a gateway connected through Claude Tag's federated agent access, and the error was HTTP 502 with the reason `upstream request failed`. That reason means Claude got no answer from the gateway or API it called. Either it couldn't connect, or the connection closed or timed out before a valid response arrived. No answer is not proof that nothing happened, because the request might have arrived anyway. Creating an order changes data, so a blind retry could place it twice. She asks the gateway's owner to check the logs for the first request, and asks Claude to retry only once they show that the order wasn't created.